**A million-line Zig-to-Rust port in a migration guide**

Bun's port of a million lines from the Zig programming language to Rust features in Anthropic's guidance on large code migrations. That guidance goes step by step through how to run such migrations with AI agents. Published on July 16, 2026, it carries the title "How Anthropic runs large-scale code migrations with Claude Code".